# Recipe: a short inventory check with the `ant` CLI

**Goal.** Before a deploy, glance at a handful of Claude Platform resources from a terminal, without writing a program.

**Why the CLI.** Skills, vaults and files belong, with agents and environments, to the control plane: resources handled once per deploy or now and then. The Anthropic CLI, `ant`, suits that pace, whether from CI or a terminal. The usual calls are `list`, `retrieve` and `archive`, and `--debug` is there for closer inspection.

**1. Provide a credential.** Export `ANTHROPIC_API_KEY`, or pass the key with `--api-key-stdin`. An auth token works as well, through `ANTHROPIC_AUTH_TOKEN` or `--auth-token-stdin`. When both kinds are present the API key is used, because it is checked first and the first match wins. From `ant` 2.17.0, adding `--profile` causes both environment variables to be ignored.

**2. Bound the listing.** List commands keep fetching pages on their own. The total is capped with `--max-items N`, shown here on the models list:

```sh
# stops after 10 results
ant models list --max-items 10

# pages of 10, fetched until the list ends
ant models list --limit 10
```

`--limit` tells the server how large each page should be. It places no ceiling on the overall output.

**3. Trim the output.** Add `--transform` with a GJSON path to pull out the fields you want. No `jq` step is required.

**4. Send a body if a call needs one.** Use the command's typed flags, or feed YAML on stdin. Hand-written JSON, as in a `curl` call, is unnecessary.